**Scheduled tasks for postmortem drafts**

A scheduled task in Claude Cowork is created by asking Claude to set one up or by opening Scheduled in the sidebar. For postmortems, it gets the first draft written before the review meeting is scheduled. An example request:

```
Set up a scheduled task for every weekday at 6pm: check PagerDuty for incidents resolved in the last 24 hours, run /incident-response on each one, and write the draft to Incidents/<incident-id>/incident-response-draft.md.
```